Hannah searched her Google Cloud logs for the moment Claude reported `injection failed` with HTTP 502 and found nothing. She concluded that Anthropic had never issued a token.

That conclusion doesn't follow. For a Google Cloud identity connected through Claude Tag's federated agent access, the reason for a refusal can appear in two Cloud Audit Logs entries. The Security Token Service API entry covers the token exchange. The IAM Service Account Credentials API entry covers impersonation, if the connection names a service account.

Both belong to the Data Access audit logs, which Google leaves off by default, so Hannah should confirm that they are on. Google also doesn't log every refused exchange, so an absent entry isn't evidence about the token. With no logged reason, she checks the attribute condition, then issuer, mapping and audience, then the service account grant.